Contributors to a hiking club's trail-conditions bot open pull requests and push experimental branches all week. The maintainer wants none of those runs to reach the Claude API as the deploy identity, only runs triggered by a push to `main` in this one repository.

In the Anthropic Terraform provider, the `match` argument of `anthropic_federation_rule` expresses that condition through claims in the GitHub token:

```hcl
match = {
  claims = {
    repository_id       = var.github_repository_id
    repository_owner_id = var.github_repository_owner_id
    ref                 = "refs/heads/main"
    event_name          = "push"
  }
}
```

The two IDs pin the repository and its owner, `ref` pins the branch, and `event_name` pins the trigger. The token's subject is deliberately left out, since GitHub Actions writes the subject in more than one format.